In a shift-scheduling tool for restaurants, a hand-written rule guesses how hard each request is and picks a reasoning allowance to match: small for a simple swap, large for rebuilding a holiday week. The numbers go into `budget_tokens`, a habit from earlier Claude models, and the tool now runs on Claude Sonnet 4.6.

That manual `budget_tokens` mode is called extended thinking, and it is deprecated on Claude Sonnet 4.6. The model supports adaptive thinking, in which it decides for itself how much to think. The developer still has a control: the effort parameter steers adaptive thinking, and its default for Claude Sonnet 4.6 on the Claude API is `high`. Moving to adaptive thinking lets the team delete the difficulty-guessing rule and its token allowances, and adjust effort when they want to influence how much Claude Sonnet 4.6 thinks.